**`tool_choice` set to `tool` or `any`: three outcomes with thinking**

Setting the Claude API's `tool_choice` to `tool` or `any` forces Claude to call a tool. What happens depends on the thinking type and the model:

- With extended thinking, which is deprecated, the request fails with a 400 error.
- With adaptive thinking, the request works. The tool call is the first thing in the response, and no thinking block is present.
- On models that don't support forced tool use, every such request is rejected.